When a task needs a brand-new Google file, or stretches across several files, Anthropic considers Claude itself the most sensible place to start. Working from a Claude chat on Google files relies on the Google Docs, Sheets, and Slides connectors, which Anthropic released in beta on October 6, 2026 for creating and editing those files.